Before buying anything, a training coordinator wants to know whether a free project from the open-source world could give her non-technical colleagues an AI agent. Joe Tustin of Cyera, the company's Principal Technologist for Applied AI, tried that route first. He found no shortage of code harnesses, but said an interface that was not very clearly built by engineers was pretty hard to find. Such tools make sense to someone who understands what a routine or a cron job (a scheduled, recurring task) is; those ideas look obvious, he said, but a person who has never used them will not know how to use the tool. When he saw Claude Cowork, Tustin told himself, "Okay, this meets us exactly where we are."